**Q: My `foreach` over a Claude Managed Agents stream never ends, even after the agent has clearly wrapped up. What's the PHP for getting out?**

The session event stream is open-ended, so your code has to break out itself. Leave the loop on a `session.status_idle` event whose stop reason is anything other than `requires_action`, then close the stream:

```php
foreach ($stream as $event) {
    // handle the event
    if ($event->type === 'session.status_idle' && $event->stopReason->type !== 'requires_action') {
        break;
    }
}
$stream->close();
```

Both halves of the condition count. An idle session with `requires_action` is waiting on your code, for example for a decision on a paused tool call, so the loop must keep running in that case. The `$stream->close()` call belongs after the loop.